"Which one goes first?" asks a developer at an insurance-quote chatbot company. She has a newer release of the agent server to install, and the sandboxes also need a new API version. Her team runs self-hosted Claude Managed Agents on Google Kubernetes Engine (GKE), so the second job is the move from Agent Sandbox `v1alpha1` to `v1beta1`.

Her cluster's GKE version decides the order, and the dividing line is 1.36.3-gke.1767000.

On an earlier version, she completes the Claude Managed Agents upgrade first. She starts the move only when she is sure that she'll keep the new release.

On 1.36.3-gke.1767000 or later, she upgrades the server chart, `cma-server`. For the sandbox chart, `cma-sandboxes`, she skips the `helm upgrade` command that the upgrade guide gives and follows the migration path for her GKE version in its place.